**I worked through a science lesson with Claude earlier in our chat. I shouldn't need to paste it again to get it differentiated, right?**

Right. The science reference of the `k12-lesson-differentiation` skill, in Anthropic's k12-teacher-skills repository, calls this Scenario A. When a lesson was produced or discussed earlier in the conversation, the skill tells Claude to use it directly and not to ask the teacher to share it again.

The opposite case is Scenario C, where no lesson is present at all. There Claude is told to ask before proceeding, with this wording: "Happy to differentiate. Do you have a specific lesson in mind? You can paste it, share a file, or tell me the grade + topic + standard and I'll work from that."